When Anthropic works in your S3 bucket or with its KMS key, it does so as IAM roles that you created in your own AWS account. Access begins with Anthropic assuming one of those roles, and that request comes from an AWS account on Anthropic's side. For Enterprise Frontier Safeguards customer-owned storage on Amazon S3 (beta), the account that assumes the roles has the ID `804820989669`.